**Q: Our gateway's models endpoint was down this morning, but Claude Code still listed yesterday's models under `/model`. Where is it remembering them?**

In a cache file. Claude Code saves gateway model discovery results to `~/.claude/cache/gateway-models.json`, or on Windows to `%USERPROFILE%\.claude\cache\gateway-models.json`. Setting `CLAUDE_CONFIG_DIR` moves the cache under that directory instead. Every startup refreshes the list by calling the gateway's `/v1/models` endpoint. When that request fails, or the gateway doesn't implement the endpoint at all, the `/model` picker falls back to the list cached at the previous startup or to Claude Code's built-in model list. What you saw this morning was the cached fallback.